Dmitri, a backend developer on Ubuntu, tested whether Claude Code could still write to his home folder. He asked Claude to run this command, expecting a failure:

```bash
touch ~/sandbox-probe
```

Afterward the file was sitting in his home folder. Claude Code's Bash sandboxing, which limits where Claude's shell commands can write, should have blocked it, with `Read-only file system` on Linux and WSL2 or `Operation not permitted` on macOS.

When `~/sandbox-probe` appears, Dmitri first deletes it. He then types `/sandbox` to check that sandboxing is on and that the programs it needs are installed; on Linux and WSL2 these include bubblewrap and socat. The test belongs in the Manual permission mode, in a project folder other than the home folder, with **No** chosen if Claude asks to rerun the command unsandboxed.